**OAuth client** is the heading under which an Owner finds **Tunnel OAuth configuration**, the setting that lets an MCP tunnel connector in Claude Enterprise hold its own OAuth URLs. The setting is turned on during the creation of a custom connector in claude.ai at **Organization settings > Connectors**, with **Web** as the type if the dialog asks. Open **Advanced** if the dialog has it, and make OAuth the **Sign-in method**. An existing connector for the same MCP server has to be removed beforehand, and each member then connects again.